**Q: We run Claude Desktop against our own inference provider instead of Anthropic's. Can it still get at our company's Box files, or is that off the table?**

It can. When Claude Desktop is deployed on third-party inference, Claude works with your organization's Box content through Box's remote MCP (Model Context Protocol) server at `https://mcp.box.com`.

Two pieces have to be in place. The first is an OAuth client that a Box admin creates for the Box MCP server. The second is a client secret helper script on each device, which is a small script that prints that OAuth client's secret for Claude Desktop. The admin then adds the Box server to the Claude Desktop configuration, and each user signs in to Box in the browser.